`ZOOM_WEBHOOK_SECRET` is the environment variable that holds the Zoom webhook secret token in the webhook server example of the Zoom plugin, part of Anthropic's knowledge-work-plugins repository. The token itself comes from the Zoom app's Feature page. The Express.js server loads the variable into a constant named `WEBHOOK_SECRET_TOKEN`:

```javascript
const WEBHOOK_SECRET_TOKEN = process.env.ZOOM_WEBHOOK_SECRET;
```